A marketer for a language school collects sign-ups through online forms and ads, posts on social networks, and messages students in a chat app. Before adding an automation tool to his AI setup, he wants to see whether the services he relies on are mentioned by name.

The Zapier plugin's listing in the Claude marketplace gives him a list to check. It says the plugin offers triggers and actions, the starting events and the tasks that make up an automation, for Facebook Lead Ads, Typeform, LinkedIn, Instagram, YouTube, Google Ads, Telegram, and webhooks. He can compare his own tools with those eight names at claude.com/marketplace/plugins/zapier. The eight are a small part of the total that the listing claims, which is 10,000+ apps in its headline description and 8,000+ apps in its body text.